**Q: I pasted my Slack channel ID, something like `C0456EFGH`, into the URL for the Claude Tag channel update. Is that the ID it wants?**

That's a different ID. On the Claude API's beta Update Slack Channel endpoint, `POST /v1/organizations/claude_tag/slack_channels/{id}`, the `id` path parameter is a string holding the channel's identifier, and it starts with `slch_`.

The channel object that the endpoint returns keeps the two apart. It has a top-level `id`, and separately a `slack` object whose `channel_id` holds a value like `C0456EFGH` next to a `workspace_id` like `T0123ABCD`. A quick check before calling: the value you substitute for `{id}` should begin with `slch_`.